**Uniqueness and immutability of `version` in the MCP Registry**

The `version` string in a Model Context Protocol (MCP) server's `server.json` file MUST be unique for each publication of that server to the MCP Registry, which is in preview. After publication the string cannot be changed, and neither can the other metadata published with it. A server that has already published `"version": "1.0.0"` therefore needs a different string the next time it is published.